**Regrouping and pinning sessions in agent view**

After running `claude agents` to open agent view in Claude Code, sessions can be grouped by state or by directory, and Ctrl+S flips between the two. Ctrl+T pins the selected session, or unpins it if it is already pinned. To put either behavior on a different key, you need Claude Code v2.1.257 or newer and a bindings block for the `Agents` context. The grouping switch is called `agents:switchView`, and the pin toggle is called `agents:togglePin`.